**`removal_started: true` and the retry schedule**

`status.removal_started` equal to `true` on an External Storage, Anthropic's record of a `draining` Amazon S3 bucket for Enterprise Frontier Safeguards (EFS, beta), calls for repeated Admin API deletes:

- Send the delete again every few minutes until it succeeds.
- Allow about 30 minutes for that.
- Contact your Anthropic account team if refusals continue after an hour.

Should a delete return 503, nothing changed, and you try again later.